**`oauth.clientSecret`**

`oauth.clientSecret` holds an OAuth client secret for a remote server in `managedMcpServers` in Claude Desktop on 3P (third-party). It is needed only if the provider requires a secret. The Admin Console stores just one kind in this field, a Google Desktop-app secret (GOCSPX-…). Other secrets are supplied by the `oauth.clientSecretHelper` script, which takes priority over `clientSecret`.